**`evaluate_retrieval` and `evaluate_end_to_end` in the Claude Cookbook RAG guide**

`evaluate_retrieval` and `evaluate_end_to_end` are the two Python evaluation functions in the Claude Cookbook guide "Retrieval augmented generation", published July 2, 2024. Retrieval augmented generation (RAG) fetches chunks from a knowledge base and gives them to Claude so it can answer domain-specific questions. The first function scores only the fetching step, reporting precision, recall, F1 and Mean Reciprocal Rank (MRR). The second checks whether the final generated answer is correct.

```python
avg_precision, avg_recall, avg_mrr, f1, precisions, recalls, mrrs = evaluate_retrieval(
    retrieve_base, eval_data, db
)
e2e_accuracy, e2e_results = evaluate_end_to_end(answer_query_base, db, eval_data)
```